A project in Claude Code on the web is meant for a longer body of work. You create the project and let Claude coordinate the parallel sessions for you. Claude Code on the web itself runs in the browser at claude.ai/code with no local setup, and it can run multiple tasks in parallel.